**Troubleshooting: problems after restoring `budget_tokens` in Claude API requests**

These entries apply to applications that moved to adaptive thinking (`thinking.type` set to `"adaptive"`, depth controlled by `output_config.effort`) and then tried to go back to extended thinking (`thinking.type` set to `"enabled"`, with a fixed budget in `budget_tokens`).

**Symptom: the request fails with a 400 error.**
Look at the model first. If it is Claude 4.7 or later, for example Claude Opus 5.6, the cause is the value `"enabled"`, which these models reject. No rollback exists for them. Remove `budget_tokens`, set the type to `"adaptive"`, and adjust depth through `output_config.effort`.

**Symptom: the request succeeds but misses the prompt cache.**
On Claude Opus 4.6 and Claude Sonnet 4.6, this is expected for the first request after the budget returns. Thinking settings form part of the cached prompt, so changing them from adaptive to a budget means the next request misses the cache.

**Question: when should the setting be switched in a running conversation?**
On Claude Opus 4.6 or Claude Sonnet 4.6, put the `budget_tokens` budget back between turns.

**Question: is a fixed budget ever the intended setting?**
Yes, on models that don't offer adaptive thinking. Claude Haiku 4.5 and Claude Opus 4.5 have extended thinking only, so `budget_tokens` is what requests to them should use.